**`src/app/api/desk/stream/route.ts` in the Research Desk solutions**

`src/app/api/desk/stream/route.ts` is the SSE (server-sent events) event-stream proxy of The Research Desk, a Next.js and TypeScript workshop app for Claude Managed Agents in Anthropic's anthropics/cwc-workshops repository. Among the workshop's numbered `TODO(workshop-N)` stubs, which mark code for participants to write, this file corresponds to TODO 2. Its finished version is kept in the solutions folder at the same path it has in the app.

| TODO | File | Contents |
|---|---|---|
| 2 | `src/app/api/desk/stream/route.ts` | SSE event-stream proxy |